**Q: I keep seeing the name Blank Metal in connection with Claude. Is it a big consultancy?**

No, it is small. Blank Metal is a North American professional services company with a team of 30 people, founded in 2025. Anthropic's customer Q&A with the firm describes it as an AI-native engineering firm that helps enterprises take AI from pilot to production. One feature of how it works is that the team runs its own operations on Claude before deploying anything for a client. That internal use includes business development, scheduling and the day-to-day work of getting a company off the ground.